**Q: Which Stripe endpoints does the review-reputation skill in Anthropic's Small Business plugin hit?**

Two of them. For disputes created in the reporting window, it calls `GET /v1/disputes` via `stripe_api_read` and reads each dispute's `reason` and `status`. For refunds over that same window, it calls `GET /v1/refunds`.

```
GET /v1/disputes
GET /v1/refunds
```

Refunds are included on purpose. In the skill's words, "a run of refunds against one product is a theme before it is a review." A cluster of refunds on one item therefore counts as a customer-feedback theme even when nobody has posted a public review about it yet.